**What a Skill is on the Claude Platform**

A Skill is a folder that holds instructions, scripts, and resources. Claude loads the folder dynamically to perform better on a specialized task. Every Skill is built around one file named SKILL.md, which packages the instructions. A developer uploads that package a single time and can then attach it to any `messages.create` call on the Claude API.

The content of a Skill is a team's own way of doing something. Typical examples are the format of a status report, a checklist for reviews, or the way release notes get written. Claude reads the Skill, works through the procedure it describes, and returns output in the shape the team defined.

Skills are easy to confuse with tools, but they answer a different need. A tool links Claude to data or to an action: "look up this code section" and "send this email" are tool jobs. Claude issues the call and something else runs. A Skill works as a playbook. A request such as "generate the daily status report following this template" is a procedure that Claude reads and carries out, and carrying it out sometimes includes Claude running the scripts bundled in the Skill folder. Put briefly, tools concern what Claude can do, and Skills concern how you want it done.

Loading is progressive. At startup, Claude's context receives only each Skill's name and description. The complete Skill enters context later, once the agent decides that the Skill is relevant. Because of this two-stage loading, the context stays lean even when many Skills are available.